A duplicate-cleanup job at a veterinary-supply ordering assistant removed the older of a wholesaler's two profile records. Now the wholesaler's storage, registered under the deleted record, is refused when it comes to activation.

The assistant's maker offers Enterprise Frontier Safeguards (EFS) to its customers on Claude Platform. After a platform deletes a customer's user profile, activation of that customer's bucket can be refused. Recovery takes three actions. The maker first deletes the bucket's registration. It then registers the customer's bucket again, using the wholesaler's current user profile and a new bucket name. Finally, it gives the wholesaler the new file and commands from **Finish setup**.

The old bucket name isn't reused, so the wholesaler should expect a different name along with the new file and commands.